**Q: We're a small team putting a Claude feature into production. Nothing exotic, just everyday stuff, and we don't want it slow or pricey. Is there a middle option?**

That middle option is Claude Sonnet. It offers a balanced combination of intelligence, speed and cost, and it works well for most production work. The current model is Claude Sonnet 5, which you select in the Claude API by passing `claude-sonnet-5` as the `model` parameter. Drafting client updates is a typical job for it.

Before settling on Sonnet 5, run some representative examples through Claude Haiku 4.5, the fastest and lowest-cost tier. If Haiku's quality holds for your use case, you can stop there and save money. If it doesn't, Sonnet 5 is the next step up.